Each Monday, a payroll clerk types out the same sequence: open the hours export, group it by department, flag overtime. She keeps the wording in a text file and pastes it in.

Claude Desktop v20.10192.0 (2026-12-29) added, for third-party (3P) deployments, an offer from Claude to turn steps that a user often repeats into a skill. The clerk can accept that offer when it appears. It did not appear where the administrator had set `skillCreationEnabled` to `false`. The release also described plugin suggestions: when Claude suggested a plugin, its reply waited up to ten minutes for the user to choose Add or Not now. If the user added the plugin, Claude could then use that plugin's skills. A paused reply after a plugin suggestion means that Claude is waiting for one of those two buttons.